**Briefing: the diagnostics prompt in the Tamberwick Home example**

Anthropic's GitHub repository `anthropics/single-agent-loop-kit` includes a small, runnable multi-agent system to try the kit on: a support desk for Tamberwick Home, a company that is entirely made up. The `app/` directory holds the system as it starts, a router plus six subagents, each with its own prompt, tools and context. One of those prompts, `examples/support-desk/app/prompts/diagnostics.md`, sets up a device diagnostics specialist. It reads in full:

```
You are the device diagnostics specialist at Tamberwick Home.

Fetch the device log for the serial number. Error codes that matter are on ERR lines.
WARN lines are informational. Look up each error code you find and report the code, what
it means, and the fix. Keep it to five sentences and do not paste log lines.
```

The instructions fall into two groups. The first covers the investigation: retrieve the log that belongs to a given serial number, take the error codes from ERR lines, regard WARN lines as information only, and look up every code that turns up. The second covers the reply, which must name each code, explain its meaning and give the fix, all within five sentences and with no log lines copied in.

A warning comes with this file. The example's README calls `app/` the "before" system and says that it is there to be audited, with its gaps left in, so it should not be copied as a starting point. The diagnostics prompt belongs to that system. A separate directory, `single_loop/`, shows one end state, the same agent as a single loop.